**Our identity provider issues JWTs to dozens of workloads. Could one of the others authenticate as our Claude Platform OAuth app?**

It could if its JWT fits your app's settings. In the Claude Platform OAuth beta, `auth.claude.com` accepts as a client assertion any JWT from your identity provider that matches the app's subject pattern and claim conditions. A broad pattern therefore admits every workload whose `sub` claim matches it.

To restrict access, narrow those two settings in the app's client authentication setup. If your back end's subject is `workload:prod:claude-integration-backend`, for instance, check that the subject pattern doesn't also match your unrelated workloads, and use the claim conditions to tighten it further.